**Writing the loop for a bucket picker**

An internal admin tool at a hotel group offers a dropdown of the company's connected buckets. Its developer needs to fetch them all and decide how to order them.

The Admin API lists buckets registered for customer-owned storage in Enterprise Frontier Safeguards (EFS, in beta) as External Storage records, which are Anthropic's records of your buckets:

```
GET /v1/organizations/external_storage
GET /v1/organizations/external_storage?page=<next_page>
```

The first call returns 20 results, newest first, so recently added buckets lead the dropdown. Each later call passes the previous response's `next_page` value as `?page=`. For fewer round trips, the developer passes `?limit=`, which allows up to 1,000 results per page.